A nonprofit's volunteer developer tries to look up board calls by subject, and the request is rejected for a missing permission. He fixes that, picks a meeting, and the next request for its linked materials fails in the same way.

He has hit two missing-scope failures on the Zoom MCP server. A scope is a named permission that a tool requires, and each of the two meeting tools needs its own. The troubleshooting notes in the Zoom plugin's zoom-mcp skill give the matches. If `search_meetings` fails with a missing scope, add `meeting:read:search`. If `get_meeting_assets` fails with a missing scope, add `meeting:read:assets`.

The skill lists both scopes as prerequisites of its semantic search and meeting assets path, which runs the two tools in sequence. Adding only the first explains why his search worked and the asset retrieval then failed.